**Briefing: Advanced-tier controls for agent inputs, outputs and configurations**

Anthropic's "Zero Trust for AI agents" guide sorts its controls into Foundation, Enterprise and Advanced tiers. Advanced is aspirational for most organizations and a baseline for those with high-risk deployments or stringent regulatory requirements. This briefing covers what Advanced means for three controls.

**Inputs.** Advanced input sanitization is multi-layer validation with constitutional classifiers and spotlighting. Multiple detection methods are applied in sequence, including AI-based classifiers trained on adversarial examples. Spotlighting clearly delimits untrusted content: it uses the known input schema established earlier to help the LLM distinguish system instructions from user input, with the user input treated as less trustworthy. For organizations developing their own models, the guide notes that techniques like constitutional classifiers can also be applied during training, producing specifically trained LLM guards that monitor input and output alike.

**Outputs.** At this tier, output filtering becomes human-in-the-loop approval for high-risk actions. A person reviews any action with significant consequences before it executes, the intended action is described clearly, and approval decisions are logged for audit. The practice is not reserved for Advanced deployments. The guide calls human-in-the-loop review "valuable at any tier and absolutely necessary for high-risk actions."

**Configurations.** Advanced configuration integrity means immutable infrastructure with attestation. Agents are deployed as immutable images, and the integrity of each image is verified through attestation before execution. A running agent is replaced rather than modified.